A fleet-dispatch app uses the Claude API's strict mode for its tools, and the team also wants most of those tools to load only when needed. One engineer objects that strict mode builds a grammar from the tool definitions and caches it. If the loaded set keeps changing, he expects that grammar to be rebuilt again and again.

On Claude 5.5 and earlier models, this doesn't happen. The `defer_loading` setting, which keeps a tool out of the system-prompt prefix until the model discovers it through tool search, acts independently of grammar construction for strict mode. The grammar builds from the full list of tools, regardless of which ones are deferred. Grammar caching is therefore preserved when tools load dynamically.

On those models, the team can apply `defer_loading` to its strict-mode dispatch tools. Prompt caching also survives, since discovered definitions are appended as `tool_reference` blocks in the conversation history.